The team behind a parcel-tracking assistant notices a pattern in its cache hits on the Claude API. With Claude Haiku 4.5 and thinking turned on, hits look healthy while the assistant looks up shipments with tools. They fall off whenever the customer types a follow-up question.

This comes from how prompt caching, which reuses an unchanged earlier part of a prompt, interacts with thinking blocks, the parts of a response that carry reasoning. Claude Haiku 4.5 by default retains thinking only for the turn in progress. The customer's new message isn't a tool result, so it strips all the earlier thinking, and the messages miss the cache from the first removed block onward. Cached tools and the system prompt are kept.

To hold hits across the conversation, the team can change the default with thinking block clearing, or use a model such as Claude Haiku 5.5, which keeps thinking from all earlier turns.